**Q: Is the compaction trigger a hard ceiling on prompt size? I want Claude Haiku 5.5 prompts to stay under 100,000 tokens.**

It isn't a ceiling. Threshold compaction on the Messages API runs once a request's prompt has already reached the trigger, so the prompt used to write the summary can be larger. In Anthropic's Claude Haiku 5.5 test, where each user turn added 10,000 tokens, the summary was written from that prompt plus 44 tokens, and the total ran as much as 7,269 tokens above the trigger. With the trigger at 90,000, the biggest prompt was 97,269 tokens, which stayed below 100,000, where long context prices begin. Leave headroom based on how much your own turns add.